**First-request usage with four Claude cache breakpoints**

`cache_creation_input_tokens` holds nearly all of the input on the first Claude Messages API request that uses four `cache_control` breakpoints for prompt caching. It counts the tokens in every cached segment: tools, instructions, RAG (retrieved knowledge base) documents and conversation history. `cache_read_input_tokens` is 0, since there are no cache hits yet. `input_tokens` includes only the tokens after the final breakpoint, which is near 0 when that breakpoint sits on the final user message.